**What is `ant beta:worker` for? I saw it in a colleague's notes about Claude Managed Agents.**

That is the CLI command for the prebuilt workers that drive a `self_hosted` environment in Claude Managed Agents (beta). Their settings and conventions fall into four groups: the `ant beta:worker` CLI flags, environment variables, filesystem paths, and SDK helper options.

The ready-made tooling is useful because self-hosting shifts one duty to you. In sessions with `self_hosted` environments, and only in those, your integration is responsible for providing `agent_toolset` results through the `user.tool_result` event. The SDK helpers and the CLI do this automatically.